Claude for PowerPoint respects the template of the deck it is working in. The add-in reads the slide master, layouts, fonts and color scheme, and it uses them consistently. There is one caution: for complex or heavily customized templates, users should always verify that the output matches their organization's brand guidelines.